For three quarters running, a strategy manager had postponed estimating the size of a new market because nobody could spare the weeks it needed. Travis Bryant, Head of US Mid-Market GTM at Anthropic, addresses work like this in his second recommendation for sales teams: run big strategic projects as overnight Claude Cowork routines. His showcase example is the run in which Claude Cowork scored 4,000 accounts in one night. He says the same shape works for TAM (total addressable market) sizing, account research, comp benchmarking, and "anything historically deferred because no team had the hours for it." If needed, he notes, the prompt can be refined the next morning.